**Where does the truncation check go: `try` or `except`? Anthropic Python SDK.**

Put it in `try`. A truncated reply from the Claude Messages API is a successful response with `stop_reason` set to `"max_tokens"`, so you read it from the returned object. The `except` branch is for failed requests, which you catch as `anthropic.APIStatusError` and sort by `status_code`:

```python
client = anthropic.Anthropic()

try:
    response = client.messages.create(
        model="claude-opus-5-6",
        max_tokens=1024,
        messages=[{"role": "user", "content": "Explain tide tables."}],
    )
    if response.stop_reason == "max_tokens":
        print("Response was truncated")
except anthropic.APIStatusError as e:
    match e.status_code:
        case 429:
            print("Rate limit exceeded")
        case 500:
            print("Server error")
```

Status 429 means that a rate limit was exceeded, and status 500 means a server error.